Clearing credentials after uninstalling a Helm-based MCP tunnel (Claude Platform, research preview) works with one command however the tunnel was set up:

```bash
kubectl -n mcp-tunnel delete secret mcp-tunnel mcp-tunnel-token mcp-tunnel-cert --ignore-not-found
```

Which Secrets actually exist depends on the setup path. An operator who did not use programmatic access made two of them personally, `mcp-tunnel-token` and `mcp-tunnel-cert`. Programmatic access instead leaves one Secret that carries the release name, here `mcp-tunnel`.